**Four days, and no idea how to divide them**

Two university friends are taking a four-day trip after exams. One wants a ready-made plan. The other has already picked out a food tour and a museum visit and wants them included.

The Civitatis plugin in the Claude marketplace handles multi-day trips in either way. When asked for a day-by-day itinerary, Civitatis can build one automatically from the destination's top activities. It also lets the traveler customize the itinerary with specific tours that they have already found.

The first friend would simply name the destination and ask for a day-by-day itinerary. The second would ask for one that includes her food tour and museum visit. They choose the customized route, which keeps her two picks in the schedule. Among the plugin's tools is one named suggest-itinerary.